**The Google Cloud project as a trust boundary**

The Google Cloud project is the unit that separates Claude Managed Agents (beta) workloads on Claude Models on Google Cloud (Anthropic managed). Access on that platform runs through Google Cloud IAM, and an IAM role applies to every workspace inside a project. Workloads that differ in trust level go in different projects, and so do their vaults, the stores of credentials that agents use. Splitting them into two workspaces of one project leaves both within reach of the same role.